**Q: I'm new to this. Once the Strand AI connector is added to Claude, what can I actually do from start to finish?**

You can carry a slide from upload to downloaded results. Within Claude, the Strand AI connector lets a researcher upload a de-identified whole-slide image and browse samples along with the markers available for prediction. Before committing to a run, you can estimate the credits it will take. You can then run an inference job, meaning a model prediction on the slide, or cancel one. Cell segmentation can also be requested. Results download in either of two formats, OME-Zarr or OME-TIFF. All of this is for research use only and is not intended for clinical or diagnostic procedures.